The internal-investigation skill in Anthropic's employment-legal plugin (claude-for-legal repository) tells non-lawyers who need an attorney, solicitor, barrister or other authorised legal professional to contact their professional regulator for a referral service. It names the state bar in the US, the SRA or Bar Standards Board in England & Wales, and the Law Society in Scotland, Northern Ireland, Ireland, Canada or Australia, with the jurisdiction's equivalent applying elsewhere.